In the advisor role, Claude Sonnet 5.5 (`claude-sonnet-5-5`) supplies plans and course corrections to eight executor models through the Claude API's beta advisor tool. An executor is the model named in the request's top-level `model` field, which does the task. The eight span three model lines: Claude Sonnet 5.5, Sonnet 5 and Sonnet 4.6; Claude Opus 4.8, Opus 4.7 and Opus 4.6; and Claude Haiku 5.5 and Haiku 4.5. A Claude Sonnet 5.6 executor does not accept Claude Sonnet 5.5 as its advisor.